Halfway through a long maintenance procedure, a field-service agent stops, and the access credential for its parts-catalog MCP server needs replacing. The developer also wants to turn streaming on.

Resumable Messages (beta, header `resumption-2026-10-08`) permits both edits. A resuming request sends the resumption token and the appended blocks, and beyond those it can change only:

- `max_tokens`, `stream`, `server_timeout_minutes`, `service_tier` and `thread`
- `cache_control`, apart from the top-level value on a thread continue request
- the `thinking.block_binding` setting
- the authorization tokens in `mcp_servers`

All remaining fields, the beta headers, the user profile and the complete blocks stay as they were. The exceptions are the latest `container` ID and the specific changes allowed when Resumable Messages is combined with other features or with refusals and fallback. Rewording an earlier complete block is not among the listed changes.